`client.organization.workspaces.members.update` changes the role that a member holds in one workspace, for example to `workspace_admin`. This Claude Admin API method in the Python SDK takes the user ID as its first argument and the workspace as the `workspace_id` keyword. `add` and `list` in the same namespace are different, as they begin with the workspace ID. In a Claude Console organization, the credential is an access token from `ANTHROPIC_AUTH_TOKEN`, with `ANTHROPIC_API_KEY` unset.

```python
client = anthropic.Anthropic()

member = client.organization.workspaces.members.update(
    "user_01WxYzAbCdEfGhJkMnPqRsTu",
    workspace_id="wrkspc_01JwQvzr7rXLA5AGx3HKfFUJ",
    workspace_role="workspace_admin",
)

print(f"workspace_role: {member.workspace_role}")
```